How much independent work Claude puts into a task before replying depends on two things. The first is the problem itself, since Claude scales what it does to what it has been asked. The second is an adjustment that the user can make to push that starting point higher or lower. In Claude Chat and Claude Cowork, this adjustment is called the effort setting.